# Incident review: a build job that depended on a laptop sign-in

**Background.** A team used the `ant` CLI, the command-line client for the Claude API, with a profile named `builds`. A profile is a named group of settings and stored credentials. Its token came from `ant auth login`, the interactive browser sign-in, and was scoped to the workspace chosen at that time.

**What happened.** The team created a new workspace and wanted an unattended build job to use it. An engineer added one line to the job:

```bash
ant profile set workspace_id wrkspc_01... --profile builds
```

The `--profile builds` flag did its job: it selected which profile the edit applied to, and that profile's config recorded the new workspace. The job still saw only the old workspace's resources.

**Cause.** Setting `workspace_id` changes the config and nothing else. The existing token was not rebound, and it stayed tied to the workspace it was minted for.

**Fix on developer machines.** Two commands, in this order, give an existing profile a token for the new workspace:

```bash
ant profile set workspace_id wrkspc_01... --profile builds
ant auth login --profile builds
```

Because the sign-in names `builds`, it also makes `builds` the active profile, the one that commands use when they name none.

**Fix for the build job.** The second command is interactive, and that sign-in is meant for local development and scripting on your own machine. The team moved the job to Workload Identity Federation, the non-interactive authentication option for CI, servers and containers.